**Q: I set a custom retention window in Claude Enterprise. When does the countdown start, the day a chat is created?**

No. With a custom retention window, the period after which conversation content is deleted automatically, the clock for a chat runs from its last message. For a project, the clock runs from the project's last update.

Chats kept inside a project are the exception to the chat rule: the project's window applies instead of the chat's. With the shortest window of 30 days, a standalone chat's 30 days count from its last message, while a chat inside a project follows the project, whose 30 days count from its last update.